Akil — New York City is a plugin listed in the Claude marketplace. It brings New York City public records into Claude, where a user can explore properties and permits, public schools, city contracts and spending, organizations, and neighborhood context. The records come with source references, context, and coverage limits.